Marking a user profile as eligible again will not help a customer whose Enterprise Frontier Safeguards (EFS) approval was declined or withdrawn. The platform serves that customer as one without EFS. Both situations show up the same way when the profile is retrieved with `GET /v1/user_profiles/{id}`: the field `programs.efs.status` holds the value `rejected`.